**The install finished cleanly, so I have the newest `ant` CLI, right?**

I reran the command from our onboarding notes, `go install 'github.com/anthropics/anthropic-cli/cmd/ant@latest'`, saw no complaints, and ticked off the Claude API `2026-10-21` upgrade.

**Answer:** A clean run proves nothing here. That older path goes on installing the latest v1 release of Anthropic's `ant` CLI, and it prints no error or warning while doing so. Version 2.0.0, the first to use API version `2026-10-21`, lives at a path that includes `/v2`:

```bash
go install 'github.com/anthropics/anthropic-cli/v2/cmd/ant@latest'
```

Update the onboarding notes with that line. Colleagues who install through Homebrew or from the release downloads have nothing to rewrite, because the Homebrew command and the downloads are the same as before.